`request_uri` is the short-lived reference that Sign in with Claude (beta) returns for a successful pushed authorization request to `https://auth.claude.com/v1/oauth/par`. The response has HTTP status 201 and a JSON body with a second field, `expires_in`, showing that the reference lasts 600 seconds. Your back end passes `request_uri` on when it redirects the browser.

```json
{
  "request_uri": "urn:ietf:params:oauth:request_uri:EXAMPLE",
  "expires_in": 600
}
```